**Q: Total beginner here. What does the thinking feature on the Claude API actually do, and am I forced to show all of it?**

Thinking lets Claude reason through a problem first and answer afterward. In a response, that reasoning is carried in thinking blocks, apart from the `text` of the answer. You aren't forced into one view: the developer chooses how much of the reasoning to see. Configuration happens through the `thinking` field, and there are defaults for display. Two practical points help early on. Thinking tokens are billed. And if you later add tools, you return the thinking blocks unchanged with each tool result, because Claude continues the same response from that reasoning.